**Tracing web session commits and editing "Other" answers externally**

Commits and PRs created from Claude Code web sessions started to carry the URL of their session on January 16, 2026, through the session URL attribution added in version 2.1.9. That version also helped users who preferred an external editor when filling in the "Other" input field of AskUserQuestion. The key combination that provided external editor support there was Ctrl+G.